A front-end developer named Ingrid has Claude Code running a dev server in the background while a helper task surveys her component library. The conversation is getting long, yet she holds off shortening it. She fears that both jobs will be killed, or that Claude will forget them and launch second copies.

Neither concern should stop her from running `/compact`. Compaction in Claude Code summarizes the conversation history to fit the context window, and background commands keep running through it. So do background subagents, which work in their own separate context windows. Claude Code also reminds Claude which ones are still running, so that Claude doesn't start a duplicate.

Ingrid can compact without stopping the server or waiting for the survey to finish. The automatic compaction pass works the same way as `/compact`.